A key left over from a finished project can be switched off from a script, with no visit to the Claude Console. The script needs the key's ID, which starts with `apikey_`, and sets the key's status to inactive through the Claude Admin API. Renaming uses the very same Python SDK method, `client.organization.api_keys.update`, by supplying a `name` argument.

```python
client = anthropic.Anthropic()

retired = client.organization.api_keys.update(
    "apikey_01Rj2N8SVvo6BePZj99NhmiT",
    status="inactive",
)

print(retired.id, retired.name, retired.status)
```